# Briefing: the closing steps of skill-creator

**Subject.** The skill-creator skill in Anthropic's anthropics/claude-plugins-official repository ends its work on a skill with description optimization and packaging. Each has a tool requirement that Claude has to respect.

**Description optimization.** The description field in a skill's SKILL.md frontmatter is, according to skill-creator, the primary mechanism that determines whether Claude invokes that skill. An optimization loop tries improved wordings and returns JSON containing `best_description`, which is selected by test score rather than train score to avoid overfitting. The stage depends on the `claude` CLI tool, and on `claude -p` in particular, so Claude is told to skip it when working on Claude.ai.

**Step 4: Apply the result.** This is the final step of the optimization. Claude copies `best_description` out of the JSON output and updates the frontmatter of SKILL.md with it. The user is shown the description before and after the change and is given the scores.

**Package and Present.** This step is conditional on a tool called `present_files`. Claude checks for the tool and moves on without the step if it isn't available. When the tool is there, Claude packages the skill and presents the `.skill` file:

```bash
python -m scripts.package_skill <path/to/skill-folder>
```

The argument is the path of the skill's folder. After the command finishes, Claude directs the user to the path of the resulting `.skill` file, which is what they install.